Before sending trace data anywhere else, an engineer building a freight-quote bot in Ruby wants to watch his Claude API calls scroll by in the terminal. He only needs to confirm on his laptop that something is being recorded.

The Anthropic Ruby SDK's OpenTelemetry tracing handles this once a tracer provider that prints each span to the console is registered. A span is the record of one traced operation. The setup adds a `SimpleSpanProcessor` wrapping a `ConsoleSpanExporter`, and then creates the client:

```ruby
require "anthropic"
require "opentelemetry/sdk"

OpenTelemetry::SDK.configure do |config|
  config.add_span_processor(
    OpenTelemetry::SDK::Trace::Export::SimpleSpanProcessor.new(
      OpenTelemetry::SDK::Trace::Export::ConsoleSpanExporter.new
    )
  )
end

client = Anthropic::Client.new
```

In this setup `Anthropic::Client.new` takes no arguments. The registration has to run before the first call he wants traced, so he keeps the `configure` block above any code that requests a freight quote from Claude.